**Design note: one record shape for Compliance API activities**

A service that stores activities from the Compliance API endpoint `GET /v1/compliance/activities` can split each one into a shared envelope and type-specific detail.

**The envelope.** Activities such as `parent_organization_settings_updated`, `payment_method_updated`, `pending_share_created`, `phone_code_sent` and `platform_agent_created` share the same outer fields. Each has a `type` and an `actor`, and the actor is one of several kinds, among them `APIActor`, `UserActor` and `UnauthenticatedUserActor`. The fields `id`, `created_at`, `organization_id` and `organization_uuid` are optional, so their columns must accept empty values.

**Types with only the envelope.** Four types add no fields of their own, which makes `type` the carrier of their meaning:

| Type | Meaning |
|---|---|
| `payment_method_removed` | A saved payment method was removed from the organization. |
| `payment_method_updated` | The organization's default payment method was updated. |
| `phone_code_sent` | A user requested a phone verification code. |
| `phone_code_verified` | A user successfully verified their phone code. |

The members of each pair should keep separate labels. Removing a saved payment method is a different event from updating the default, and requesting a code is a different event from verifying it.

**A type with detail.** `parent_organization_member_updated` records that a user was granted a parent-organization admin role or had that role changed. Its detail includes `parent_organization_id`, `user_id`, `role` and `action`, which is `added`, `role_changed` or `unspecified`. Store `user_id` apart from `actor`, because `user_id` names the user whose role was set. Label `role` as the current role: it is the role the user now holds on the parent organization.